A trademark administrator at a winery looks at a freshly built tracking file and is puzzled that a mark shows only a couple of future dates, although it could be renewed for decades. Nothing has been dropped. The file is the `portfolio.yaml` register of the `/ip-legal:portfolio` skill in the IP Counsel plugin of Anthropic's claude-for-legal repository, and the short list is deliberate.

During initialisation, the skill tells Claude to populate each asset's `next_deadlines` list with only the two or three closest upcoming items. Further-out deadlines, such as 10-year renewals decades away, are computed on demand during reports rather than stored speculatively. To see what is due, she runs:

```
/ip-legal:portfolio --report
```

A report refreshes the computed deadlines for every asset. They remain reference only, to be confirmed with the relevant registry before filing or paying.